**Q: Two retries isn't enough for my overnight batch of Claude calls. Can I change how often the Anthropic SDK tries again?**

Yes, set `max_retries`. The Anthropic SDKs already retry 429 (rate limit) and 5xx (server-side) errors automatically with exponential backoff, and the default is `max_retries=2`. Raising that value gives your overnight job more attempts with no retry loop of your own.

More retries won't clear every 429, though. When the error comes from reaching your usage tier's monthly spend cap, the response has no `retry-after` header and retries fail until access resumes. On the Messages API you can recognize that case because `error.details.error_code` is `enforced_spend_limit_reached`.